**One choice, with friendly names over internal codes**

Warehouse staff at a furniture distributor use an assistant connected to a Model Context Protocol (MCP) server. When it asks which depot should ship an order, the options are codes such as `WH-02`, and nobody remembers which city that is. The integration engineer wants readable names while keeping the codes.

`TitledSingleSelectEnumSchema` solves this. In MCP schema version 2026-07-28, it is the `elicitation/create` form schema for selecting exactly one value when every option carries a display title. The field needs `type: "string"` and a `oneOf` array whose entries are `{ const: string; title: string }` objects. `title`, `description` and `default` are optional.

```json
{
  "type": "string",
  "title": "Shipping depot",
  "oneOf": [
    { "const": "WH-01", "title": "Leeds" },
    { "const": "WH-02", "title": "Bristol" }
  ],
  "default": "WH-01"
}
```

Here the codes remain the enum values, and the city names serve as their labels.